**If I share my NDA skill in Claude, I assume the other reviewers can edit it. How do I stop them from changing the steps?**

You don't need to do anything, because shared skills in Claude are view-only. A skill is a saved workflow, and the people you share it with run it as written. Each reviewer who turns on the shared skill and types its command, such as `/nda-first-review`, runs the steps you wrote as its author. Skill sharing applies on Team and Enterprise plans, unless it is off for your organization.